**One place to set an agent's role and reach**

Yuki, a technical writer who scripts in Python, wants an agent that edits docs but never runs shell commands. She has been stuffing all the rules into each prompt.

In the Python Agent SDK, these settings belong in `ClaudeAgentOptions`, the configuration dataclass for Claude Code queries. Every field has a default, so she sets only what she needs. The tool, prompt and permission fields include `tools`, `allowed_tools`, `disallowed_tools`, `system_prompt`, `mcp_servers`, `strict_mcp_config`, `permission_mode`, `permission_prompt_tool_name`, `can_use_tool`, `hooks`, `sandbox` and `ask_when_auto_mode_cannot_check`.

`allowed_tools` auto-approves tools, apart from calls that still need approval, and Claude can still call the session's other tools. To block one, she uses `disallowed_tools`.

```python
from claude_agent_sdk import ClaudeAgentOptions

options = ClaudeAgentOptions(
    system_prompt="You are a careful documentation editor",
    permission_mode="acceptEdits",
    disallowed_tools=["Bash"],
)
```